**Does an outcome evaluation run alongside open scripts, now that everything is async?**

It doesn't. In a Claude Managed Agents session with async tools, the agent can keep working and answering messages while tool calls run, but an outcome evaluation waits. It holds off until one of two things is true: no script is open, or a stop ends the turn.

So one open script is enough to delay the evaluation, even when the agent has already replied to you. If that script has a call waiting on your approval or your custom tool result, answer it. The async tools setting itself covers the primary thread, subagents and the threads of workflow runs, but not an outcome evaluation's thread.